One Claude Platform update, dated February 24, 2025, helped two kinds of application. Those that used tools with Claude got an implementation aimed at better overall performance, which Anthropic called token-efficient tool use. Those that needed image analysis from a Haiku model got it through newly added vision support, and the model that received it was Claude Haiku 3.5.